A purchasing manager wants approvers to answer requests in Zoom chat by clicking a choice, and her developer has to add those choices to the bot's message.

The chatbot example in the Zoom plugin, a partner-built Claude plugin in the anthropics/knowledge-work-plugins repository, adds buttons with a body element of `type: 'actions'`. The `sendMessageWithButtons(toJid, accountId, options)` helper takes `title`, `message` and `buttons` from `options` and sends this content:

```javascript
{
  head: {
    text: title
  },
  body: [
    { type: 'message', text: sanitizeMessage(message) },
    {
      type: 'actions',
      items: buttons.map(btn => ({
        text: btn.text,
        value: btn.value,
        style: btn.style || 'Default'
      }))
    }
  ]
}
```

Each entry in `items` is one button with `text`, `value` and `style`. When a button has no style, the helper falls back to `'Default'`. The message text, cleaned by the `sanitizeMessage` helper, comes first in `body`, and the buttons follow it.